**Reference card: the five jobs of a prefill and what does each job now**

Prefilling is the practice of writing the first part of an assistant message yourself so that Claude picks up from your words. On the Claude API, Claude 4.6 and later models and Claude Mythos Preview refuse the technique in the final position of a conversation: when the last assistant turn is a prefilled partial message, the request returns a 400 error. Models released before that line still accept prefills, and assistant messages placed earlier in a conversation are untouched by the change.

The technique lost most of its purpose as model intelligence and instruction following improved. Developers typically reached for it in five situations, and each one has a replacement.

| Old job of the prefill | Replacement on models that reject last-turn prefill |
| --- | --- |
| Controlling output format | Ask for the structure in the prompt, use structured outputs, or, for classification, use a tool with an enum field of valid labels |
| Eliminating preambles | A direct system prompt instruction, XML tags around the output, structured outputs, or tool calling |
| Avoiding bad refusals | Clear prompting in the `user` message |
| Continuing partial responses | A user message that quotes the interrupted text, or a retry of the request |
| Context hydration and role consistency | Reminders in the user turn, tools that hold context, or hydration during context compaction |

The refusal row needs the least engineering. Some applications opened Claude's reply with agreeable words to steer past a refusal that wasn't warranted. Claude 4.6 and later models are much better at refusing only when appropriate, so stating the request plainly in the `user` message should be sufficient, and the prefilled opening can be deleted.